**Is there anything from Anthropic showing real companies running agents on Claude Sonnet 5?**

Yes. Anthropic has an on-demand webinar titled "Production-Grade Agents on Claude Sonnet 5: Live with Zed and ClickHouse". It gives an inside look at how those two companies run real agentic workloads on Claude Sonnet 5, in production and at scale. Three speakers are featured: Neel Chotai, a Backend Engineer at Zed; Ryadh Dahimene, who works in AI/ML Product at ClickHouse; and Musa Mohannad, a member of Anthropic's Technical Staff working in Applied AI. The webinar is listed on claude.com among Anthropic's resources.